Before a lunchtime demo, Samuel, an engineering manager at a travel agency, wants to show his team four things running live: a simple exchange with Claude, a conversation with follow-ups, a single question and answer, and a conversation picked up later. He has no time to write four scripts.

The hello-world-v2 example in the anthropics/claude-agent-sdk-demos repository covers all four with the Claude Agent SDK V2 Session API, the TypeScript functions named `unstable_v2_*`. He installs the dependencies once, then runs `v2-examples.ts` with a mode name:

```bash
npm install
npx tsx v2-examples.ts basic       # Basic session
npx tsx v2-examples.ts multi-turn  # Multi-turn conversation
npx tsx v2-examples.ts one-shot    # unstable_v2_prompt()
npx tsx v2-examples.ts resume      # Session persistence
```

The `basic` and `multi-turn` modes match his first two items, `one-shot` demonstrates `unstable_v2_prompt()`, and `resume` shows session persistence.